After copying a working `.gitlab-ci.yml` into a new repository, a mobile team lead found that mentions of the AI assistant produced no response there, while the old repository worked as before.

The copied file defined a job for Claude Code for GitLab CI/CD, the beta integration maintained by GitLab. That job needs credentials, which are kept in GitLab CI/CD variables and never committed to the repository. Missing variables can keep Claude from responding to `@claude` commands, so she should confirm that they are present for the new project.

With the Claude API, the variable is `ANTHROPIC_API_KEY`, added as a masked variable (protected as needed) under **Settings** → **CI/CD** → **Variables**. With Amazon Bedrock or Google Cloud's Agent Platform, the cloud provider's variables must be present instead, such as `AWS_REGION`, or the project and region variables for Google Cloud's Agent Platform.